Greta administers Windows workstations and needs to stop developers from choosing Opus 4.6 on one project. A Claude Code PreModelSwitch hook (v2.1.251 or later) runs before a requested model switch, and on Windows it can launch a PowerShell script:

```json
{
  "hooks": {
    "PreModelSwitch": [
      {
        "matcher": "claude-opus-4-6",
        "hooks": [
          {
            "type": "command",
            "command": "powershell.exe",
            "args": ["-NoProfile", "-ExecutionPolicy", "Bypass", "-File", "${CLAUDE_PROJECT_DIR}/.claude/hooks/block-opus-46.ps1"]
          }
        ]
      }
    ]
  }
}
```

She saves this as `.claude/hooks/block-opus-46.ps1` in the project:

```powershell
$hookInput = $null
try { $hookInput = [Console]::In.ReadToEnd() | ConvertFrom-Json -ErrorAction Stop } catch {}
if ($null -eq $hookInput) {
  [Console]::Error.WriteLine("Blocked: can't read hook input")
  exit 2
}

if ($hookInput.to_model -match 'opus-4-6') {
  [Console]::Error.WriteLine('Opus 4.6 is retired for this project. Use a newer model.')
  exit 2
}
exit 0
```

Exit code 2 refuses the switch, both when the destination `to_model` matches and when the input is unreadable. Every other case exits 0. Automatic fallbacks don't trigger the hook.